Forward-compatible parsing of Security posture events means following three rules when reading the Activity Feed of Anthropic's Compliance API. Pass through any undocumented value of `control`, `action`, or another field. Ignore fields that the parser does not expect. Give a missing key and a `null` value the same handling, so that an `org_security_control_attestation_updated` activity without `previous_status` is processed like one containing this:

```json
"previous_status": null
```